A news-monitoring agent's long-lived Kubernetes deployment uses a gateway for its sandboxes' outbound traffic. During an upgrade, `helm upgrade` fails for the sandbox configuration. The deployment was first installed on release 0.15.0 or earlier.

For such installations of self-hosted Claude Managed Agents, each sandbox values file that sets `egress.mode: gateway` must name the server's two Services, or `helm upgrade` fails. The right names depend on `earlierNames` in the server values file, the setting that keeps the older `cma-onprem` object names. With `earlierNames: true`, add:

```yaml
egress:
  gateway:
    serverService: cma-onprem
    serverEgressService: cma-onprem-egress
```

With `earlierNames: false`, set `serverService` to `cma-server` and `serverEgressService` to `cma-server-egress`. The team checks every sandbox values file in the new release and adds both values wherever the gateway mode is set.